Five data subject rights (access, deletion, correction, portability and objection) are each checked for whether they can be exercised and how. Just before that table, every risk is logged with an L/M/H rating for likelihood and for impact, a specific control as mitigation, an owner, and a status reading Done, Planned or Gap, and the remaining risk after mitigations is assessed. Sections 5 and 6 of the default Privacy Impact Assessment template work this way in pia-generation, a skill from Anthropic's privacy-legal plugin in the claude-for-legal repository.